The Zoom plugin's pre-built video UI guide, in Anthropic's knowledge-work-plugins repository, compares development time for three ways of adding Zoom video to an app. It estimates 1-3 days for the Zoom Video SDK UI Toolkit, rated low effort as a drop-in solution. The Meeting SDK, which embeds Zoom Meetings, is put at 3-5 days and medium effort. The raw Video SDK takes 2-4 weeks by the guide's estimate and is rated high effort, because the developer builds all the UI.